# Case Study: A Sales Team Adopts Claude Tag in Stages

A sales team turned to Claude Tag, which brings Claude into Slack channels, before any of its tools were connected. In the first stage Claude worked from Slack content alone. It caught the team up on long account threads, triaged the request channel, turned a planning discussion into a doc, and tracked a launch project from channel history.

Account questions needed data that lived elsewhere, so the admin planned connectors, which give Claude its own credential for an outside tool. Two categories fit the team's work:

- **Go-to-market tools** (HubSpot, Gong, Salesforce) with read access provide pipeline and customer state for account questions. The team chose Salesforce and Gong.
- **Knowledge and docs tools** (Google Drive, Notion, Confluence) with read access ground answers in design docs, runbooks, and prior decisions. The team chose Notion.

The admin did not administer Salesforce. Two options were open: send the Salesforce administrator a setup link, or ask for a service account scoped to read-only or a specific project, with the credential delivered through a secrets channel. The admin asked for a read-only account.

Every tool received an account dedicated to the agent. As a result, Claude's activity could be audited separately in each tool's logs, and the admin could revoke the agent's access to any one tool without affecting a salesperson's access.